**Choosing which group budget pays first in the Claude apps gateway**

When one developer belongs to several groups, there is a question of whose pooled budget gets charged before the others. The Claude Code 2.1.319 release made that order configurable in the Claude apps gateway. It did so through a pair of new settings, named `admin.pooled_conflict_rule` and `admin.pooled_priority_order`.